A contributor named Farah is reading through the partner-built Zoom plugin in the GitHub repository anthropics/knowledge-work-plugins and wonders which part explains how an agent reaches meetings and transcripts through tools, and why she can't call it directly. The part she wants is the `zoom-mcp` skill. It guides planning and troubleshooting of tool-based access to meetings, recordings, meeting assets and transcripts through the Zoom MCP connectors that come bundled with the plugin.

Its front matter contains `user-invocable: false`, so it isn't meant to be invoked by the user. The intended path is to go through `design-mcp-workflow` or `setup-zoom-mcp` first. Work then routes to `zoom-mcp` for details of the tool surface, what the connectors expect for authentication, and constraints specific to MCP.